"We're better, but I can't get reps to explain why in a way buyers believe," a product manager at a field-service software company tells a colleague. His current list has a dozen vague bullet points with nothing backing them.

The competitive-brief skill in Anthropic's marketing plugin addresses this in its battlecard, a one-page competitor reference for sales and marketing teams. The "Our Differentiators" section lists 3-5 specific ways your product or approach is different. Each entry has three parts: the differentiator, why it matters to the customer, and proof.

To follow the format, the product manager would trim his dozen points to between three and five, make each one specific, and then write two more lines under it. One says what the customer gains from the difference, and the other supplies the evidence. An entry without proof is incomplete under this format.